**Q: Before I try a beta Claude API feature from the `ant` CLI, where do I look up the header value to pass?**

You can skip the lookup. In the Anthropic CLI (`ant`), commands under the `beta:` prefix have the correct `anthropic-beta` header set for them automatically. That header is the one a beta feature needs on a request, and with `curl` you would add it yourself. With `ant`, choosing the `beta:`-prefixed command is the whole step, and there is no header to type or keep in sync in your script. If you are converting a `curl` script, leave its `anthropic-beta` line out and call the matching `beta:` command.